Diego's automation tried to withdraw a pending organization invitation and got an HTTP 403 back. His error handler prints only the status number, which leaves him guessing about what to put in the bug report.

The Claude API's Delete Invite endpoint, `DELETE /v1/organizations/invites/{invite_id}`, lists one error code of its own: `sandbox_egress_restricted`, returned with HTTP status 403. The code is found in the response body, as the value of `error.details.error_code`.

Diego should therefore parse the body of the failed response and log that nested field next to the status. If `error.details.error_code` reads `sandbox_egress_restricted`, he has hit the endpoint's listed error. The status number alone does not confirm this, because any method of the Claude API can also return the general HTTP errors.